**Q: Love that Claude Managed Agents grants include a friendly name like "Ticket triage"! Can our permission rules just key off that?**

Please don't. That value is the `nickname` claim, and it must not be used for authorization. In a workload authorization grant (beta, available by request), the JWT Anthropic sends to your token endpoint, you identify the agent by `iss` and `sub` together:

```json
{
  "iss": "https://identity.anthropic.com/issuers/iss_abcdefghijklmnopqrstuv",
  "sub": "wimse://identity.anthropic.com/issuers/iss_abcdefghijklmnopqrstuv/agent/agent_011CYm1BLqPXpQRk5khsSXrs",
  "nickname": "Ticket triage"
}
```

Here `iss` is the customer's issuer URL and `sub` is the agent's identifier. Treat that pair as the agent's identity, and leave `nickname` out of access decisions.